A procurement officer at a food distributor is drafting a rollout plan for Claude. Her manager asks which of the newly announced controls are fully released and which are still in testing, so that the schedule doesn't rest on something the company may not have yet.

Anthropic's announcement of December 9, 2026 drew the line this way for Claude Enterprise. Label blocking, which stops Claude from acting on files and email with chosen Microsoft Purview sensitivity labels, was generally available. Three features were in beta, with availability varying by organization: inference hook file checks, which let a company's data security tools allow or deny attached files; label IDs on upload events in the Compliance API; and connector visibility in the Admin API and Compliance API. She lists blocking as released and marks the other three to confirm for her organization.